**Replay's limits with later async results**

A replay resends your full copy of a conversation with `"thread": {"type": "create"}`, starting a new message thread on the Claude Messages API (beta header `message-threads-2026-08-12`). After a 404 on an async tool result, it gets that one result delivered. It promises nothing about the results that follow on continue requests, the requests that carry only new messages. The new thread expires 5 minutes after its last request, like any thread. Some threads also answer each request holding a later result with `thread_not_found` once more, so the handler has to run as often as needed.